**Annotated listings: where the changing text goes in a cached Claude API request**

Prompt caching in the Claude API reuses a prompt only up to the first byte that differs, and a `cache_control` marker sets a breakpoint that ends a cacheable prefix. The two JSON fragments below apply that rule to different kinds of changing text.

*Listing 1: a new question against fixed material.*

```json
"messages": [{"role": "user", "content": [
  {"type": "text", "text": "<shared context>", "cache_control": {"type": "ephemeral"}},
  {"type": "text", "text": "<varying question>"}
]}]
```

One user message holds two text blocks. The marker closes the shared part, whether that is few-shot examples, retrieved docs or instructions. The question carries no marker, as it is different each time. With the breakpoint at the very end of the prompt, each call would store a separate entry that nothing reads.

*Listing 2: a new operator instruction against a long conversation.*

```json
"system": [{"type": "text", "text": "<stable core>", "cache_control": {"type": "ephemeral"}}],
"messages": [
  ...history,
  {"role": "user", "content": "..."},
  {"role": "system", "content": "Terse mode enabled - keep responses under 40 words."}
]
```

Top-level `system` keeps exactly the bytes it had before. The final entry is a mid-conversation system message, and it sits behind the cached history. It needs a supporting model and platform, for example Claude Haiku 5.5 as the model, and no beta header; Claude Sonnet 5 does not offer it.

An alternative to Listing 2 writes the instruction as a `<system-reminder>` block inside the user turn. The cache treats the two alike. They differ under prompt injection: `role: "system"` cannot be spoofed, while text in user or tool content can be forged by whatever writes to user-visible input.